**Q: I'm building a small web app that embeds Zoom meetings. It'd be simpler to compute the Meeting SDK signature in the browser and skip a backend. That's fine for a simple app, isn't it?**

No. The Meeting SDK Signature Playbook, part of the partner-built Zoom plugin for Claude in the anthropics/knowledge-work-plugins repository, makes this its first rule: generate Zoom Meeting SDK signatures server-side only, and never ship the SDK Secret to the browser or app. The rule lists no exception for small or simple projects, and its wording covers apps as well as browser code. In practice, your server keeps the SDK Secret and produces the signature, and the client works with the finished signature without ever holding the secret.